# Troubleshooting: a group policy on the Claude apps gateway doesn't apply to Okta users

**Symptom.** The Claude apps gateway's `gateway.yaml` has a managed policy, an entry under `managed.policies` that pairs a `match` with a `cli` block of settings. Contractors who sign in through Okta don't receive this one:

```yaml
managed:
  policies:
    - match: { groups: [contractors] }
      cli:
        availableModels: [claude-haiku-4-5]
        permissions: { allow: [Read, Grep] }
```

**See what arrives.** Start the gateway with `CLAUDE_GATEWAY_LOG_LEVEL=debug`. At that level the operational log lists the claim names in each id_token, which helps diagnose the `groups_claim` setting. The other levels are `info` (the default), `warn` and `error`. Audit events are always emitted, whichever level you choose.

**Cause 1: groups were never sent.** Okta emits groups only if two conditions hold: the gateway requests the `groups` scope, and the Okta app's groups claim filter lets them through. Check the filter in Okta and the scope in the file.

**Cause 2: the issuer is the Okta org server.** Its id_tokens can leave out email and groups. `userinfo_fallback: true` is required for that issuer and makes the gateway fetch the missing values from `/userinfo`.

Both gateway-side fixes belong in the `oidc` block:

```yaml
  userinfo_fallback: true
  scopes: [openid, profile, email, offline_access, groups]
```

The gateway reads its file once, at startup, so restart it after editing.

**A look-alike problem.** If contractors see only `claude-haiku-4-5` but can still use tools other than Read and Grep, the policy is matching correctly. An `allow` list auto-approves the tools it names and blocks nothing. Restrict tools with `deny` rules, for example `deny: ["WebFetch"]`.